**Checking which tool versions a cloud session has**

To learn what versions are installed in a Claude Code cloud session, put the request to Claude, which executes every command on the session VM. Ruby, PHP, bun, PostgreSQL, and Redis are examples of tools that have to be queried with their own version commands, such as `psql --version`. Most other pre-installed tools are covered by one shell command, `check-tools`. Typing it with a leading `/` is the wrong approach, because it is a program on the VM that Claude runs.